**Our company is on a Team plan. I believe we can use Claude Code's Code Review, right? Or is it Enterprise only?**

You have it right: a Team plan qualifies. Code Review, the Claude Code feature that sends a team of agents to look for bugs on each pull request, is generally available for both Team and Enterprise plans. Anthropic first announced it on March 9, 2026, and an update to that announcement confirms general availability for those two plan types.